# Worked example: returning to an old Claude Haiku 4.5 chat

Maya is on the Pro plan. In September 2026 she planned a garden layout in a Claude chat using Claude Haiku 4.5. In November she wants to pick the conversation up again, having heard that Anthropic removed Haiku 4.5 from the model selector on the Free, Pro, and Max plans on October 29, 2026. The model selector is the control where she chooses which model responds.

**Finding the chat.** The conversation is still in her account. The removal deleted nothing, so her Haiku 4.5 chats are all there.

**Continuing it.** She types a new question about spring bulbs and sends it. Because she is on the Pro plan and the date is after October 29, 2026, Claude answers with Claude Haiku 5.5. The same would happen on a Free or Max plan.

**Choosing another model.** Maya is not held to Haiku 5.5 in this chat. Claude allows a model change at any point in a conversation, so after two exchanges she selects a different model. The change begins with Claude's next response, which means her third new question is the first one that the newly chosen model answers.

**Saving a copy.** She also wants her own copy of the garden plan conversation. For that she exports her Claude data, which she can do at any time.